**Reading the body of a telemetry destination test**

After a telemetry destination passes a test in the Claude API, the caller receives JSON like this:

```json
{"result": {"type": "success"}, "type": "telemetry_destination_test"}
```

The outer `type`, `telemetry_destination_test`, labels the object, while the nested `result` carries the outcome. The beta endpoint `POST /v1/organizations/telemetry_destinations/{destination_id}/test` returns this shape, which is named `BetaTelemetryDestinationTestResponse`.